**What grounds for withholding or keeping data does the privacy-legal dsar-response skill consider?**

Step 4 of the skill, in Anthropic's claude-for-legal repository, is exemption analysis for a Data Subject Access Request. Claude is told to research the applicable rule first, then identify every exemption that plausibly applies to each item under the regime in scope. The skill's examples are third-party privacy, privilege, trade secret, security, legal obligation to retain, establishment or defense of legal claims, transactional necessity, backup rotation accommodations and freedom of expression. Each exemption needs a pinpoint cite to the controlling statute, regulation or case. Because exemption scope varies by jurisdiction and regime, the skill also requires verifying that the law is current and flagging any uncertainty.